**Porting notes: adapting an existing Python test script to the eval report format**

Many teams reach `/claude-api build-eval` with a Python script that already calls their Claude app. The script can stay, provided that its output matches what the report builder reads. Three adjustments cover the output layout.

**1. Write into a recognized directory.** The first run goes in `baseline`, and later variants go in `v1`, `v2` and so on. A script that writes to `variant_a` or `v1-better-prompt` produces files that the builder skips silently.

**2. Emit two outputs per variant.** The runner owes `results.jsonl`, which holds per-case scores, perf and tags, and `traces/<id>_rep<k>.json`, which holds each case's transcript. While the eval has only a baseline, these two are the whole job.

**3. Flatten tool use into separate string-valued turns.** Scripts often keep arguments as dicts. A trace wants one entry for the call, one for the result and one for the final reply, with arguments and results serialized into `content`:

```python
import json

turns = [
    {"role": "tool_call", "name": "get_quote",
     "content": json.dumps({"symbol": "AAPL"}, indent=2),
     "thinking": "Need the current price."},
    {"role": "tool_result", "content": json.dumps({"price": 187.42})},
    {"role": "assistant", "content": "AAPL is trading at $187.42."},
]
```

On disk, the call's `content` reads `"{\n  \"symbol\": \"AAPL\"\n}"` and the result's reads `"{\"price\": 187.42}"`. The `indent=2` argument supplies the pretty-printing that tool arguments are expected to have. The optional `thinking` field holds the extended thinking that preceded the turn.